**`@JsonPropertyDescription` and `@JsonClassDescription` in the Anthropic Java SDK**

`@JsonPropertyDescription` goes on a single parameter of a tool class and puts a detailed description of that parameter into the JSON schema that the Anthropic Java SDK derives from the class. Its class-level counterpart, `@JsonClassDescription`, describes the whole tool: when to use it and how. Both come from `com.fasterxml.jackson.annotation`. The annotated class is registered with `addTool(Class<T>)` on the builder of the beta `MessageCreateParams` class.

```java
import com.fasterxml.jackson.annotation.JsonClassDescription;
import com.fasterxml.jackson.annotation.JsonPropertyDescription;

@JsonClassDescription("Look up the shipping status of an order. Use when the user gives an order number.")
static class GetOrderStatus {

    @JsonPropertyDescription("The order number, e.g. A-1042")
    public String orderNumber;
}
```